**We turned on `strict: true` for our tools and we stream the responses. I assumed the arguments always come through parameter by parameter. Can I build on that?**

Don't rely on it. Strict tool use, which you enable by setting `strict: true` on a tool in the Claude API, guarantees schema validation on tool names and inputs. When you stream, those strict tool inputs have two possible delivery patterns: they can come one parameter at a time, or the whole input can arrive at once at the end of the call.

Your handler needs to accept both. A progress display that expects each parameter separately might show nothing until the call ends. JSON outputs (`output_config.format`), the other structured outputs feature, are different: they arrive one key and value at a time.